**Where an MCP task's output or error is delivered**

Under the Model Context Protocol Tasks extension, a polling client gets the final outcome of a task in the same response that reports its status. If the work finished and the status is `completed`, the server puts the output in `result`. If it went wrong and the status is `failed`, the server fills in `error`. Every poll returns the task's state at that moment, and the server method responsible is `tasks/get`.